During a short storage outage, Kwame's project-assistant agent kept answering users as though nothing were wrong. He only learned later that parts of some saved conversations never reached his database.

That behavior is by design in the Claude Agent SDK. His app uses a `SessionStore`, the adapter that mirrors session transcripts to durable storage, and those mirror writes are best-effort. When the SDK cannot deliver a batch to the store, it drops that batch, emits a system message with the subtype `mirror_error`, and lets the query continue. Because Kwame depends on the stored transcripts, he should alert on those messages. In TypeScript:

```typescript
for await (const message of query({
  prompt: userInput,
  options: { resume: sessionId, sessionStore },
})) {
  if (message.type === "system" && message.subtype === "mirror_error") {
    console.error("Transcript batch was not stored", message);
  }
}
```

He replaces the `console.error` line with a call to his own alerting system.